**Q: Am I right that the On-Call Kit tests its drafted playbooks on incidents that were kept out of the drafting?**

That's right. Phase 3 (Validate) replays incidents that were held out untouched during mining, grades each replay and writes the outcome to `replay-results.md`. In the fictional web-shop example in Anthropic's oncall-kit repository, 8 held-out incidents were replayed for an 87% pass, with one graded as a failure. That failure was a card-decline spike misattributed to a coincidental deploy. It produced a proposed diff to the `card-declines.md` reference file, the diff was applied, and the gate passed.